**I pasted the email example at the bottom of my self-hosted Claude Managed Agents settings file, and now the server won't start. What did I break?**

Search the file for `console:`. The email example includes its own `console` section, and a self-hosted Claude Managed Agents server doesn't start if the settings file has two `console` sections. If yours already had one, the paste created a duplicate.

Delete the pasted `console` section and move its `url` line into the original one, next to the keys already there:

```yaml
console:
  # keep your existing console settings here
  url: https://cma.example.com
```

The `url` value is the address that alert emails link to. Restart the server once the file has a single `console` section.